**I'm mapping Claude Security findings to our tracker's fields. What basic information does each one carry?**

In Claude Security (in beta for Enterprise plans), every finding includes these descriptive and tracking fields:

- **Title**: a short descriptive name.
- **Severity**: Critical, High, Medium, or Low.
- **Category**: the finding type, with its CWE ID when one applies.
- **Location**: the file path and line range, linked to the code.
- **Status**: Open or Resolved, along with the date it was found.
- **Assignee**: the person it is assigned to, if any.
- **History**: every change to the finding, newest first.

Allow for gaps and multiples in your mapping. The CWE ID and the Assignee may be absent, and one finding can cite several files and repositories.